The Get Plugin Version endpoint of the Claude API (Plugins API, Claude Enterprise organizations only) returns a `PluginVersion` object. In the example 200 response, `type` is `"plugin_version"`. The other fields shown are `id`, `plugin_id`, `display_name`, `description`, `manifest_version`, `release_notes`, `reach`, `components`, `content_scan`, `created_at` and `created_by`. An excerpt of the example:

```json
{
  "id": "pluginver_01KaZmQpRsTuVwXyZ2b4c6d8",
  "display_name": "Code Review Helper",
  "manifest_version": "1.2.0",
  "plugin_id": "plugin_01JyHfbRkZvD1gW7oTqXc3Ne",
  "reach": "contained",
  "type": "plugin_version"
}
```